**Can my loop skip a tool call when using the Go tool runner?**

*I'm calling Claude from Go with `BetaToolRunner`. I figured I'd inspect each response in my own loop and skip any tool call I don't like. Is that how it's done?*

That approach doesn't work in Go. `BetaToolRunner`, the beta helper that the Claude API Go SDK provides through its `toolrunner` package, automates the tool-use loop. It always runs the tools Claude asks for, and it appends both the assistant message and the tool results to the conversation itself. The code you wrap around the runner therefore has no way to deny a call.

The decision belongs in the tool's handler, the function that executes the tool. Check for approval there, ahead of the real work, and return an error to refuse.